**If the Files API needs no beta header, does that include listing one session's files?**

*I was told Files is out of beta on the Claude API, so I stripped all beta headers from my file calls. One of them lists the files for a Managed Agents session. Fine to strip there as well?*

Put the header back on that call, because it is the exception. Filtering `files.list` by `scope_id`, with the session's ID as the value, requires the `managed-agents-2026-04-01` beta header. The Files API in general needs no beta header, but Managed Agents is in beta and this session-scoped filter depends on its header.

The Anthropic SDK won't cover this for you. It adds the header on namespaces such as `client.beta.sessions.*`, but `client.beta.files` does not add it, so supply it explicitly.